**A size estimate that has to include the tool list**

An aquarium maintenance agent gives Claude several functions, such as reading tank sensors and scheduling water changes. Its developer already measures the messages in C#, but wants the function descriptions included in the measurement too, so she passes in the list she built for ordinary calls.

In the Claude C# SDK, token counting with `client.Messages.CountTokens` accepts tool definitions through `MessageCountTokensParams.Tools`. That property has its own union type, meaning a type that holds one of several alternatives. The two requests differ like this:

- Counting: `MessageCountTokensParams.Tools` uses `MessageCountTokensTool`.
- Generating a reply: `MessageCreateParams.Tools` uses `ToolUnion`.

A collection typed for one request is therefore not automatically right for the other. She does not have to track this by hand, because the C# compiler reports the difference wherever it matters.